**Exercises: the Claude code execution tool, with answers**

The code execution tool lets Claude run code in a sandboxed container during a Messages API request. Try each exercise before reading its answer.

**1.** A request uses `"type": "code_execution_20250522"`. What can it run, and which beta header accompanied it?

*Answer.* This legacy type runs Python only, and it was paired with the beta header `code-execution-2025-05-22`. Its successors, `code_execution_20250825` or later, work without a beta header and support Bash commands and file operations.

**2.** A logger records only blocks whose type is `code_execution_result`. What does it record after the tool type changes to `code_execution_20250825`?

*Answer.* It records nothing from code execution. Under a current version the API stops sending those Python result blocks and sends new response types for Bash and file operations, which the logger must be updated to handle.

**3.** Name the platforms on which the tool is available.

*Answer.* There are four, each offering it through the Messages API for all models: the Claude API, Claude Platform on AWS, Claude Models on Google Cloud (Anthropic managed) and Microsoft Foundry (hosted on Anthropic).

**4.** True or false: a `/v1/messages` request that includes the `code_execution` tool qualifies for zero data retention.

*Answer.* False. Such a request is not eligible for zero data retention, and container data is retained for up to 30 days.

**5.** What is the HIPAA status of the same request?

*Answer.* It is not eligible for HIPAA either.